The eval health audit, a check that an evaluation suite for a Claude API application is sound, has two fixed points at which it is repeated. It runs once more before the first full paid pass of the eval, and before round 1 of a hillclimb, the loop that improves a system over rounds guided by eval scores. The repeat applies whether the eval was newly written against the checklist or was an existing one that had been verified.